Product discovery for agentic commerce, offered on a read-only basis, is available to Claude through a marketplace plugin. Such a plugin looks information up and does not write changes back. In the Claude marketplace, the words "Read-only agentic-commerce discovery" describe droplinked, a plugin for discovering and verifying products across a merchant network that droplinked's listing calls KYB-attested.